**New to this: what do messages look like in a Compliance API local session transcript? My code crashes on `input.file_path`.**

It crashes because `input` is a JSON-encoded string, not an object, so you have to parse it first. For Claude Enterprise organizations, the local session messages endpoint returns transcripts of sessions on users' machines. Every message has a `role` of `user` or `assistant` and a `content` array holding these block types:

- `text`: `text`, `truncated`
- `tool_use`: `id`, `name`, `input`, `truncated`
- `tool_result`: `tool_use_id`, `name`, `is_error`, a `content` array of `text` entries, `truncated`

A tool call looks like this:

```json
{
  "type": "tool_use",
  "id": "toolu_01AbCdEfGhIjKlMnOpQrSt",
  "name": "Read",
  "input": "{\"file_path\":\"tests/auth_test.py\"}",
  "truncated": false
}
```